Trying a concept, getting it wrong and seeing why is sometimes the way to learn it. A request to Claude such as "Quiz me on this concept — I want to find the gaps before the exam does" brings a quiz into the conversation next to the explanation. Simulations with adjustable inputs and problems that react as they are worked are also possible. Claude delivers these as inline visuals, a beta feature for every plan in the Claude desktop apps and on claude.ai in a browser, with mobile not yet covered.